**Q: How do I get a topic onto the MCP Financial Services IG agenda?**

Reply in the agenda thread on Discord. Ahead of each meeting of the Financial Services Interest Group (FSIG) of the Model Context Protocol (MCP) community, the Facilitators invite agenda suggestions in a thread in the `#financial-services-ig` channel on the MCP Contributors Discord. Anyone can reply there with topics or questions. If you've taken part in the MCP Security Interest Group or the Authorization Interest Group, the process will look familiar, because FSIG's Discord-first agenda workflow follows the approaches those two groups use. The resulting agenda, or a link to it, is posted in the GitHub Discussions Meeting Notes category before the meeting.